Cache pre-warming is one of three Claude API levers aimed at a slow first request after a quiet spell; the other two are a longer prompt cache duration and keep-alives. None of them is free, since all three are billed. They also gain nothing in two situations: when traffic is steady, and when the prefix (the cached front part of the prompt) is short. They fit a workload that combines gaps in traffic with a long prefix.